Creating, updating and managing employee and HR records through an AI assistant depends on one stated condition, which is having the required permissions. When those permissions are present, the assistant can make new records and revise current ones using natural language. This capability and its condition come from the Claude Marketplace listing for the Zoho People MCP connector, also called the Zoho People MCP Server.